Update Service Account Workspace Member, in the Claude API's beta organization API, changes roles on explicit workspace memberships only. It cannot update the implicit membership that a service account has in the default workspace. To set a role on that implicit default-workspace membership, add the service account to the workspace explicitly with a different call:

```
POST /workspaces/{workspace_id}/service_accounts
```